A † beside a holding in the Current Allocation section of a drift analysis means the analytics platform's fund-health read flagged it. A single line underneath explains the mark: "† flagged by [platform]; not a recommendation". Fund-health results stay with the holdings they describe, whichever read returned them. This is how Claude is told to present them by portfolio-rebalance-review, a skill included in Anthropic's Claude for Financial Advisors plugin.